Months after a plugin was accepted into a marketplace, its author rewrote the history of the repository hosting it. No pull request touched the entry, so the curator heard nothing until a user complained. She wants to find such breakage herself.

Nightly drift detection with the `validate-plugins` action from anthropics/claude-plugins-community catches external repos that were deleted or force-pushed past their pinned SHA. Normally step 30, which clones and validates external plugins, covers only changed entries. Setting `validate-all-external` makes it scan all of them. The README's nightly workflow is triggered on a schedule and also skips the in-repo folder steps:

```yaml
on:
  schedule:
    - cron: '23 7 * * *'
  workflow_dispatch:
```

```yaml
      - uses: anthropics/claude-plugins-community/.github/actions/validate-plugins@<PINNED-SHA>
        with:
          validate-all-external: "true"
          skip-local-folders: "true"
```